Exploring early and exploiting late is the usual pattern, not a rule, in a `/math-proof:siege` run (math-proof plugin): varied independent reformulations and approaches tend to come first, focused attempts and checks of key steps afterwards, and the judge decides anew every round. It may sharpen the strongest partial result, close the most load-bearing open gap, verify something the attempt depends on, or drop a dead line for a fresh lens. The plan brief has that decision written as the final section of the round's running summary.